The policy-starter skill in the ai-governance-legal plugin of Anthropic's claude-for-legal repository checks the Role recorded under `## Who's using this` in the practice profile. If that Role is Non-lawyer, Claude is to add a line below the draft's header: "If you are not a licensed attorney, solicitor, barrister, or other authorised legal professional in your jurisdiction, bring this draft to your attorney contact ([name from practice profile]) before using any of it. This is a starting draft for their review, not a policy you can adopt."